The `content` of a `tool_result` block in the Messages API is either a string or a list of content blocks. A `tool_result` is the block that carries a tool call's output back to Claude. A Python handler function can therefore return a string, and the loop assigns it directly:

```python
result["content"] = HANDLERS[call.name](**call.input)
```

`HANDLERS` maps tool names to those functions, `call` is Claude's `tool_use` block, and `result` is the `tool_result` being built.